**Matching research tools to connectors in Claude Cowork**

To keep findings, participants and tags tied to the original interview sessions, Claude Cowork can read your research tracker through the Airtable connector. Reading transcript docs from a study folder and writing the findings doc back is handled by the Google Drive connector. Teams that hold a workshop debrief can have themes placed on a board as sticky clusters with the optional Miro connector. Each tool needs its own connector, and permissions and access remain under your control.